**Where `./data:/data` appears in the MCP tunnel Compose file**

Search the reference `docker-compose.yaml` of a Claude Enterprise MCP tunnel for the volume `./data:/data` and there is a single match. It belongs to the service whose output flag, `--output=dir:/data`, targets that same directory. Its other arguments are `--api-url=https://api.anthropic.com`, `--transport=relay`, `--skip-token` and `--register-ca`, along with `--tunnel-id=${TUNNEL_ID:?}` and `--tunnel-domain=${TUNNEL_DOMAIN:?}`, which are filled from `.env`. That service is `setup`, and the command carrying those arguments is `init`.